**How does the lead find out a teammate is done, or crashed?**

*I'm wondering whether I have to ask each teammate in my Claude Code agent team to report back when it wraps up. Also, what if one hits an API error? Does it just go quiet?*

Neither case depends on you asking. A teammate that completes its work and stops sends the lead, the session coordinating the team, an automatic idle notification, and its final answer comes inside that notification. Failures get reported too: when an API error ends a teammate's turn, the lead is told that the teammate failed and receives the text of the error. Keep in mind that agent teams are an experimental Claude Code feature, disabled by default.